**Q: Our Claude telemetry destination has five short headers, nowhere near 16 KB. Why can't I change just one of them?**

The limit check doesn't use the real length of the values you leave out. In the Claude API's beta Update a Telemetry Destination request (`POST /v1/organizations/telemetry_destinations/{destination_id}`), the resulting header set must stay within the same limits as on create. When the request sets a value, each stored value that it doesn't set counts as 4,096 bytes toward the 16,384-byte limit, because you can't read its real length.

Four untouched headers therefore account for 16,384 bytes on their own. To change one header of a destination that has four or more other headers, send the other headers' values again in the same request. Include `endpoint_url` too, since setting any header value requires it; the current URL is accepted.